The four approaches to COBOL modernization named in Anthropic's article "COBOL Modernization with AI: Breaking the Cost Barrier" are rehost, refactor, rewrite and replace. Rehosting moves the COBOL unchanged onto cheaper infrastructure, which is fast but leaves the maintainability problem in place. Refactoring restructures the code without changing its behavior. Rewriting converts it to a modern language like Java or Python. Replacing swaps the system for a commercial product, when one fits. Anthropic says most modernization efforts pick from this set.